The token printed by `gcloud auth application-default print-access-token`, sent as a Bearer value in the `Authorization` header, is the credential for pulling a skill version's zip archive through Google Cloud:

```bash
curl https://claude.googleapis.com/v1/projects/$ANTHROPIC_GOOGLE_CLOUD_PROJECT/locations/global/workspaces/$ANTHROPIC_GOOGLE_CLOUD_WORKSPACE_ID/invoke/v1/skills/$SKILL_ID/versions/$VERSION/content \
    -H 'anthropic-version: 2026-10-21' \
    -H "Authorization: Bearer $(gcloud auth application-default print-access-token)"
```

Four variables fill the URL: project, workspace ID, skill ID and version. The command is the Google Cloud (Anthropic managed) way to call Claude's beta Download Skill Version Content endpoint.